**Checking whether Access Transparency is in place for an organization**

To learn whether an organization has the Access Transparency arrangement with Anthropic, call the Compliance API's Get effective organization settings endpoint and look through the returned `settings` array. Although the endpoint normally leaves out settings that administrators cannot change, this one is present every time. The answer is a boolean that describes the organization level, found in the entry whose `name` is `access_transparency_enabled`:

```json
{"name": "access_transparency_enabled", "value": true, "type": "boolean"}
```